While proofreading a colleague's protocol, a regulatory affairs specialist notices that the list of shortened terms includes GWAS, though the trial involves no genome-wide association studies, and omits a short name the team coined for its device.

The draft was built on the clinical trial protocol template from the clinical-trial-protocol skill in Anthropic's anthropics/healthcare repository. Section 10.3, Abbreviations, lists the abbreviations used in the template itself, running from AE (Adverse Event) to US (United States). That list reflects the template, not any one trial, and the instruction says it should be customized for each protocol.

Customizing works in two directions: abbreviations not used should be removed, and new abbreviations used should be added. The specialist deletes the GWAS entry, since the protocol never uses it, and adds the device's short name with its full wording.